**Multi-session computer use agents: when to verify**

Multi-session agents built with the Claude API computer use tool should perform end-to-end verification when each session begins, and not only once an implementation is finished. Browser-based checks are valuable at that point because they catch regressions introduced in prior sessions, which code-level review on its own misses.